**Q: Our staff keep asking about "Claude in Chrome." What is it, and do I get any say as the owner of our Team plan?**

Claude in Chrome is a browser extension that lets Claude read, click and navigate websites on behalf of your users. As an owner of a Team or Enterprise organization, you control two things. The first is availability: you decide whether the extension is available for your users to install. The second is reach: you decide which sites Claude can access through it. Both are organization-level decisions, so your staff's requests come down to whether you make the extension available and which websites you are comfortable letting Claude work on.